**How do I see when a Claude Code agent got unassigned from a Slack channel?**

Query the Compliance API feed with `GET /v1/compliance/activities` and look for `ccr_agent_slack_binding_deleted`. This activity is written when a Claude Code agent's assignment to a Slack channel or workspace is removed. You can narrow the feed to just these entries:

```
GET /v1/compliance/activities?activity_types[]=ccr_agent_slack_binding_deleted
```

Each entry names the agent in `agent_id` (an ID like "cagt_01HX..."), the workspace in `slack_team_id` (like "T01ABC...") and the channel in `slack_channel_id` (like "C01ABC..."). A blank `slack_channel_id` is not missing data. It tells you that the removed assignment covered the whole workspace rather than one channel.